Cleaning up after a token leak, an Owner at a podcast network considers revoking every certificate authority (CA) on the Claude Enterprise MCP tunnel that reaches the episode library, reasoning that any needed one can simply be put back.

That plan breaks working installs. As soon as a CA is revoked, requests fail on any install that still uses it, and they keep failing until an Owner adds the CA again or the engineer replaces it. Adding it again isn't always allowed either: a CA whose key could be exposed must never be added back, which leaves replacement as the way to restore service. The leak response avoids the guesswork by having the engineer list the CAs that should be present, so that the Owner can compare the list with **Certificates** on the tunnel's page before revoking anything.